Expect a pause in new requests if your Claude Enterprise MCP tunnel on a single Docker Compose host fails even one of these tests:

* It is below its tunnel client limit.
* `docker-compose.yaml` defines only `setup`, `mcp-proxy` and `tunnel-client`.
* That file contains no `name`, `networks`, `ports`, `container_name` or named volume.
* The MCP servers stay off the running project's Docker network.

One miss rules out the uninterrupted method with two Compose projects. The host then refuses new requests while open calls end and the replacement tunnel client connects. This fallback is the standard deploy with a gap.